Leo is about to ship a customer-facing homework helper and has pasted in a calculator function from a Claude example. It works in testing, and he assumes that stripping out Python's built-in functions makes it ready for real users.

That function is `calculator(expression: str) -> str` from the Claude Cookbook "Tool evaluation" notebook (Python, published September 10, 2025). It evaluates the text it receives like this:

```python
result = eval(expression, {"__builtins__": {}}, {})
```

The empty `__builtins__` dictionary restricts which built-in names the expression can reach, but the notebook uses this restricted `eval` for demonstration only. Its comment says production code should use a safer alternative, such as a math expression parser. For his release, Leo should keep the signature if it suits him and replace the `eval` line with a parser.